A sampled flag set to off in your request's W3C `traceparent` header doesn't stop trace context from reaching a Model Context Protocol (MCP) server. The Claude API emits no span of its own for such a request, but it still sends a `traceparent` in `params._meta` of requests such as `tools/call`, with the flag left off. Servers connected through the Messages API's MCP connector or the Managed Agents MCP connector can read the flag to tell whether to record their own spans.